# Worked Example: Two Claude Code Plugins Sharing One Dependency

A user has installed plugin A in Claude Code and is about to install plugin B. Both list the git-backed plugin `secrets-vault` in their `dependencies` array, each with a version constraint (a semantic-version range). When Claude Code installs or updates a shared dependency from release tags, it looks for the highest tag that satisfies every installed plugin's range at once.

## Case 1: the ranges overlap

Plugin A declares:

```json
{ "name": "secrets-vault", "version": "^2.0" }
```

Plugin B declares:

```json
{ "name": "secrets-vault", "version": ">=2.1" }
```

Any `2.x` version from `2.1.0` upward satisfies both plugins, and Claude Code looks up the highest tag among those.

## Case 2: the ranges conflict

Suppose A requires `~2.1` and B requires `~3.0`. No version fits both, so installing B fails with a `has conflicting version requirements` message. The failed attempt changes nothing: plugin A and `secrets-vault` stay as they were.

## Case 3: an exact pin

Now A requires `=2.1.0` and no other plugin sets a range on the dependency. `secrets-vault` holds at `2.1.0`. Newer versions may be published, but auto-update passes over them for as long as plugin A is installed.

## Case 4: the pin goes away

Continuing from case 3, the user uninstalls plugin A. Since A was the last plugin constraining `secrets-vault`, the dependency is no longer held to any range. On the next update it goes back to tracking its marketplace entry.